An editor reads a machine-translated comic in which every line is correct, yet the gruff soldier and the shy schoolgirl speak in the same flat voice. She asks whether anyone claims to have solved this.

Orange, a manga startup featured in an Anthropic case study, makes that claim about its translation agent model, the Claude-powered system that handles its core translation tasks. In Orange's words: "Our Claude-powered agent model creates translations that feel natural and authentically capture the characters' tone and personality, while traditional machine and LLM-based translation struggle with 'mechanical accuracy.'" LLM here means large language model. The contrast Orange draws matches the editor's complaint, setting natural, character-true dialogue against "mechanical accuracy." It is Orange's own assessment of its system.